# Decision Guide: Picking a Build Workflow in the Zoom Plugin

The Zoom plugin for Claude (`partner-built/zoom-plugin` in anthropics/knowledge-work-plugins) exposes its help as slash workflows, each a command backed by a skill. The questions below match a need to a command.

**Is authorization still undecided?** Run `/setup-zoom-oauth`, which chooses the auth model, scopes and redirect flow for a Zoom app.

**Is the project about meetings or video?**
- An embedded or managed Zoom meeting flow calls for `/build-zoom-meeting-app`.
- Implementation details for an embedded Zoom meeting are reached through `/build-zoom-meeting-sdk-app`.
- A custom video session belongs to `/build-zoom-video-sdk-app`, which routes into its implementation details.
- Bots, recorders and real-time meeting processors are built with `/build-zoom-bot`.

**Does the app call Zoom's REST API?** Use `/build-zoom-rest-api-app` to be routed into endpoints, scopes and resource patterns.

**Does the app need to receive events?** Webhook subscriptions, signature verification and handlers are covered by `/setup-zoom-webhooks`. When WebSocket delivery fits better than webhooks, `/setup-zoom-websockets` sets it up.

**Is the target one particular Zoom product?**

| Product | Workflow | What it builds |
|---|---|---|
| Team Chat | `/build-zoom-team-chat-app` | User or chatbot integrations |
| Zoom Phone | `/build-zoom-phone-integration` | Integrations around Smart Embed, APIs and events |
| Contact Center | `/build-zoom-contact-center-app` | App, web or native integrations |
| Virtual Agent | `/build-zoom-virtual-agent` | Web or mobile wrapper integrations |